**Q: If Claude Code ignores OpenTelemetry variables in repo settings, I take it a project can't affect our telemetry at all?**

There is one thing it can do: turn a signal off. A repository's Claude Code settings can set an exporter selector, the variable that picks the exporter for one signal, to `none`. For example, `OTEL_LOGS_EXPORTER` set to `none` in the repository's `.claude/settings.json` switches off the logs signal. This doesn't work when the same variable is set by managed settings, by a `--settings` file or by the environment that you start Claude Code from. To stop repositories from disabling log export, set `OTEL_LOGS_EXPORTER` in one of those three places.